`idle` is the session status to check first when a custom tool call never comes back in a Claude Managed Agents (beta) session on a self-hosted sandbox. Look at the stop reason as well. If the session is `idle` and the stop reason is `requires_action`, work through two questions:

1. Is the call waiting for your tool confirmation?
2. Does any worker or client serve that custom tool?

A pending confirmation or a tool with no server accounts for the missing result.